On her first day at a logistics startup, an engineer is asked to prototype shipment-delay summaries with Claude Opus 5.5, running through Google's infrastructure. Her laptop is freshly wiped, and she wants to know what must exist before any code is worth writing.

The offering she is targeting is Claude Models on Google Cloud (Google managed), which Google operates within Agent Platform. Two of its prerequisites come first. One is a Google Cloud project that can use Agent Platform, and Google Cloud's page titled "Anthropic Claude models on Agent Platform" gives the setup steps. The other is the gcloud CLI, Google Cloud's command-line tool, which has to be installed for local development. Because she will test from her own machine, that second requirement applies to her. A suitable IAM role and Google Cloud credentials are also needed before she makes calls.